Ingrid, a systems administrator, is reviewing a teammate's Rust chatbot that launches a tool server as a child process. She notices that an early error skips the shutdown code entirely.

The Rust version of the Model Context Protocol (MCP) "Build an MCP client" tutorial lists three resource-management practices: always cancel the MCP session during cleanup, make sure cleanup runs even when connection or chat-loop operations fail, and avoid starting a second server while a session is active. Its `cleanup` method stops the session and child process:

```rust
async fn cleanup(&mut self) -> Result<()> {
    if let Some(session) = self.session.take() {
        let _ = session.cancel().await;
    }
    Ok(())
}
```

In `main`, the outcome of connecting and chatting is stored in `result`, and errors are raised only after cleanup:

```rust
let cleanup_result = client.cleanup().await;

result?;
cleanup_result?;
```